**Windows, stock PowerShell, corporate proxy. Are the proxy env vars enough to install Claude Code?**

Not with Windows PowerShell 5.1, the version included with Windows. There you also need your proxy set on the Windows **Settings > Network & internet > Proxy** page, because the Claude Code install script downloads through that proxy.

Once that page is set, open a new PowerShell window, set both variables, and run the installer:

```powershell
$env:HTTP_PROXY = 'http://proxy.example.com:8080'
$env:HTTPS_PROXY = 'http://proxy.example.com:8080'
irm https://claude.ai/install.ps1 | iex
```

Swap in your own proxy's address for `http://proxy.example.com:8080`. If you don't know it, ask your IT team or check your browser's proxy settings.